The Base case in the `dcf-model` skill's three-case framework (Bear, Base, Bull) takes its revenue growth from consensus or from management guidance. It assumes moderate margin expansion based on operating leverage and uses the current market-implied weighted average cost of capital (WACC). Terminal growth is aligned with GDP, at 2.5-3.0%, and capital expenditure (CapEx) assumptions are standard. The skill builds discounted cash flow (DCF) models and lives in the model-builder plugin of Anthropic's financial-services repository.